Ready-made scripts in an Agent Skill on Claude Platform, for example `fill_form.py` or `validate.py`, give Claude deterministic operations that it runs using bash. A Skill is a directory that bundles instructions, code and resources. Shipping a script is far more efficient than having Claude generate equivalent code in the middle of a task. The saving comes from what gets counted: the script's code is not loaded into context, and only its output consumes tokens.